**Reference card: channel ID names across Claude Tag API SDK languages**

The Claude Tag API is a beta for Claude Enterprise organizations. Its SDK entry point changes spelling by language:

| Language | Entry point |
| --- | --- |
| Python | `client.beta.organization.claude_tag` |
| TypeScript | `client.beta.organization.claudeTag` |
| C#, Go | `client.Beta.Organization.ClaudeTag` |
| Java | `client.beta().organization().claudeTag()` |
| PHP | `$client->beta->organization->claudeTag` |
| Rust | `client.beta().organization().claude_tag()` |

On the command line, the `ant` CLI groups the same endpoints under `ant beta:organization:claude-tag`. The SDK and the CLI both add `anthropic-version` and `anthropic-beta` to your requests.

**Spelling of the channel field.** `slack_channel_id` becomes `slackChannelId` in Java, `slackChannelID` in PHP, and `SlackChannelID` in C# and Go. `slack_workspace_id` follows the same pattern: `slackWorkspaceId`, `slackWorkspaceID` and `SlackWorkspaceID`.

**Meaning of the field.** The spelling doesn't tell you which ID the field holds. Its position in the request or response does:

| Position | Value of `slack_channel_id` |
| --- | --- |
| Query parameter | Slack's own channel ID, starting with `C` or `G` |
| Request body or response | The `id` that the Claude Tag API issued, starting with `slch_` |

`slack_workspace_id` splits the same way, with Slack's ID in a query and the API's `id` in a body or response.

**A trap in typed code.** A Go developer reads `SlackChannelID` from a response and passes it to the query parameter of the same name. The names match, but the response value is a `slch_` ID and the query expects Slack's ID. In bodies and responses, Slack's own IDs always sit under `slack`, so the value to pass is the one in `slack.channel_id`.